**Q: If I only care about a share beginning, I think I can construct `MeetingShareCtrlEventListener` from the Zoom plugin's Windows example with one function and skip the stop handler. Have I got that right?**

You have. In this Zoom Meeting SDK example, from the partner-built Zoom plugin in Anthropic's knowledge-work-plugins repository, the listener's constructor takes two optional callbacks, and both default to `nullptr`. The first is a `ShareStartedCallback`, a `std::function<void(unsigned int)>` that receives the user ID. The second is a `ShareStoppedCallback`, a `std::function<void()>` with no arguments. The listener checks that a callback is set before calling it.

```cpp
using ShareStartedCallback = std::function<void(unsigned int)>;
using ShareStoppedCallback = std::function<void()>;

MeetingShareCtrlEventListener(
    ShareStartedCallback onStarted = nullptr,
    ShareStoppedCallback onStopped = nullptr
);
```